Claude Cowork was being given the work that surrounds a team's most critical tasks rather than the core work itself, according to Anthropic's post of April 9, 2026. Anthropic made this observation about functions like operations, marketing, finance and legal. The examples it gave of such surrounding work were project updates, collaboration decks and research sprints.